The buffered `agent.message` event is the authoritative record of an agent's response text in Claude Managed Agents (beta). It is emitted after the model request that produced it completes, and it arrives whole even if the server shed preview deltas for that event. Text gathered from `event_delta` events is a best-effort preview and must never count as final. This Python SDK loop renders the record once it arrives:

```python
for event in stream:
    match event.type:
        case "agent.message":
            for block in event.content:
                if block.type == "text":
                    print(block.text, end="")
```